**Is the contact email I type in for Claude Models on Google Cloud (Anthropic managed) just a throwaway for getting the setup link?**

It lasts longer than that. When you set up your Anthropic organization, the setup link does go to the contact address, but Anthropic uses the address for service notices as well as for setup. Choose one that somebody will keep reading.

A further use depends on one condition. If you enable HIPAA readiness, Anthropic also records this address along with your acceptance of the Business Associate Agreement (BAA).

The address isn't a login for later, though. With this offering, you can't sign in to the Anthropic organization by email; you click **Open Claude Console** on the Claude page in the Google Cloud console instead.